Preparing a PDF for streaming on the web and compressing a PDF are separate goals, and the REFERENCE.md of the pdf skill in anthropics/skills gives a qpdf command for each. Removing unused objects and compressing is assigned to `--optimize-level=all`, with the result written to `compressed.pdf`. Web optimization through linearization is assigned to `--linearize`, with the result written to `optimized.pdf`.

```bash
# Remove unused objects and compress
qpdf --optimize-level=all input.pdf compressed.pdf
# Optimize PDF for web (linearize for streaming)
qpdf --linearize input.pdf optimized.pdf
```